### Why a Remote Control message can appear when you did not use Remote Control

A short-lived connection token, valid only for your own account, sits behind the link between your terminal and a Claude Code cloud session. When authentication fails or the session expires, you may read `Access denied` or `Remote Control session expired`, even though you were working with a cloud session. The explanation is shared infrastructure: cloud sessions use the Remote Control session infrastructure, and `claude --teleport` connects through it too, so its errors carry the Remote Control name.